# Handover note: scheduling the data-analysis agent's tool upgrade

You are taking over our Claude API agent just as a revised `tools` array is due to ship. Live sessions already start with a `compaction` block, the signed summary produced by on-demand compaction (beta `compact-2026-09-04`), followed by kept turns that contain thinking. Here is the plan and the reasoning.

Swapping `tools` (or `system`) under an adopted block has exactly one possible consequence: the kept turns' thinking can be invalidated. We would rather lose none, so each session gets a full compaction first, leaving no kept turns, and the new array goes out on the next request.

That full compaction is a second-round one. Send `compaction` on a request that begins with the session's current block, and leave `context_management` off it, because the two fields must not appear together. When the new block returns, discard the old one and send only the newest afterwards.

Since everything gets summarized, mid-conversation settings lapse when the block is adopted. Three kinds are affected: text instructions given in `role: "system"` messages, `tool_addition` / `tool_removal` blocks (exempt if the block carries a `tool_changes` field), and any per-message effort level. List what each session had before you compact it.

Capture the compaction requests along with the ordinary ones. With a compaction request in the capture, our comparison script `prefix_diff.py` checks its `system` and `tools` against the conversation's, compares the adopting request's `system` and `tools` against it, and confirms that the dropped range equals the messages it carried. On upgrade day the adopting request's `tools` differ from the compaction request's by design. On ordinary compactions that keep turns, the script aligns old and new requests on a kept thinking block they share.